An on-call engineer at a parcel-tracking chatbot company sees refused calls to `auth.claude.com` and wonders whether every merchant now has to approve the Claude connection again. The `error` value is `unauthorized_client`. In Claude Platform OAuth, a Beta Service whose behavior can change, it means that the OAuth app isn't set up for the request it sent.

When the value comes from the pushed authorization request (PAR) endpoint or the token endpoint, it uses up no authorization code and revokes no refresh token. The merchants' stored credentials should be kept. An authorization code still has its 5-minute lifetime, though.

When the revocation endpoint, `https://auth.claude.com/v1/oauth/revoke`, returns `unauthorized_client`, the remedy is to contact Anthropic support, or the company's Anthropic account team if it has one.